**Q: Claude Code `/usage` has a note saying `Showing last-known usage`. How stale are those bars, and how do I refresh?**

They're at most an hour old: that note means the usage bars were saved on your machine within the past 60 minutes. You're seeing it because the request for your plan limits failed, and the most common cause is rate limiting on the usage endpoint. When that request fails, `/usage` displays a note about the problem together with whatever usage bars it already has. Press `r` to try the request again.